**Claude Mythos 5.2 input and output token rates**

Claude Mythos 5.2 bills input at $8 USD and output at $40 USD, each per million tokens. Its predecessor, Claude Mythos 5.1, bills $10 USD per million input tokens and $50 USD per million output tokens. The newer model is therefore $2 USD cheaper for every million tokens sent and $10 USD cheaper for every million tokens generated, a 20% reduction on both sides.